On Google Cloud, the choice between the Anthropic managed and Google managed offerings makes no difference to which Claude models accept a thinking budget with available status: Claude Haiku 4.5 and Claude Opus 4.5 in both cases. The same pair is available on Microsoft Foundry hosted on Anthropic, Claude Platform on AWS and Amazon Bedrock (bedrock-runtime). All of this applies to the Messages API and its legacy extended thinking setting, where `budget_tokens` accompanies `thinking.type: "enabled"`.